In a hotel group's enormous all-staff Slack channel, Claude keeps asking people to try again. Smaller channels work normally. Employees have taken to mentioning it three times in a row, and Beatriz, the organization Owner, wants a lasting answer.

The message is Claude Tag's "Couldn't check this channel just now. Please try again in a moment." When one channel gets it repeatedly, the Slack membership check, part of Claude's check for guests, may be failing on an unusually large channel.

Beatriz can open the channel's page at `claude.ai/admin-settings/claude-tag`, go to the **Advanced** tab, and set **How should Claude work in channels with guests** to **Full access**, a value only an organization Owner can choose. The message usually stops, because Claude then skips the guest check in every channel that scope covers. Claude replies with the scope's full access, so she should weigh what **Full access** exposes first.